Breaking changes can arrive with a new pipeline release, so anyone upgrading from version 3.22.2 is advised to look for them on the GitHub releases page (https://github.com/nf-core/rnaseq/releases) and then change the version written in each command. This guidance concerns the nf-core/rnaseq pipeline. It appears in a reference page fixed to 3.22.2 that Anthropic ships inside the nextflow-development skill of the Bio-Research plugin, found in the knowledge-work-plugins repository on GitHub.